The Enterprise AI Transformation Guide for Retail, published by Anthropic, opens by saying that retail leaders face intense pressure, and it names three sources of it. One is razor-thin margins. Another is that Amazon and digital-native brands are elevating expectations for customer experience. The last comes from customers, who, according to the guide, demand instant gratification along with personalized service.